Self-hosting an embedding model is possible within Voyage AI by MongoDB's latest generation. One model there is open-weight, licensed under Apache 2.0, and published on Hugging Face for developers to download and operate on their own. The Atlas Embedding and Reranking API does not offer it, which makes running it yourself the way to use it in, say, a search tool that hands passages to Claude. That model is `voyage-4-nano`.